**Prompt caching in Claude**

Prompt caching is a Claude feature that keeps the computational work Claude has done on a request's messages so that follow-up requests can use it again. A request that draws on cached content costs less and runs faster than one processed from scratch. As Claude Academy's course on Claude with Google Cloud's Vertex AI teaches it, the developer marks what to cache by placing a cache breakpoint on a block. The saved work is reused only when a later request sends identical content up to and including that breakpoint.